**Q: Can a conversation run with nothing but deferred tools in the `tools` array, or does one have to load up front?**

Plan on keeping at least one tool without `defer_loading: true` in `tools`. A tool search tool counts toward that. When every tool is deferred, the Claude API answers with a 400.

An exception exists, and it needs two conditions together: the request sends the `inline-tools-2026-09-15` beta header, and `messages` holds a `tool_addition` block. The header alone does not lift the error. That route also has a price, since the first tool you define by value (a full definition sent in a `role: "system"` message) then costs one full cache miss.